A customer has asked a supplier's account manager how many units from one shipment were rejected, and the inspection records for that period cannot be found. He would like a number for his reply, and zero looks convenient.

The skills of Anthropic's Claude for Manufacturing plugin are told not to supply one. Their shared file `absent-is-not-zero.md` says that when something genuinely cannot be determined, the skill should say so and stop. The file's reasoning is that "A named gap is useful; a fabricated zero is worse than silence," because the invented figure gets acted on. It adds that these outputs go to customers, auditors and quality managers. Under this rule the output tells the account manager that the reject count cannot be determined, and it ends there.